Using one user profile for a whole application is an Enterprise Frontier Safeguards (EFS) path on Claude Platform that removes two steps: the eligibility check and the eligibility mark. It has two entry conditions, and both must hold. Your answer to the question about your end users is No, and you hold the key and bucket. The profile is then for use with that key and bucket alone. It still has to be approved for your whole application.